Step 7 is the last step of "Using Haiku as a sub-agent", a Python recipe in the Claude Cookbook published March 13, 2024. By then, Claude Haiku 5.5 sub-agents have pulled information from Apple's 2023 earnings PDFs, and Claude Opus 5.5 (`claude-opus-5-5`) has been asked for an answer plus matplotlib code. Step 7 takes the Opus response, extracts the matplotlib code, prints the non-code part, and executes the code to visualize the revenue trend. Execution uses Python's `exec` for demonstration only; in production, model-written code belongs in a sandboxed environment.